**Q: My agent starts at low effort, and later I want to raise effort and give it one more tool. Does it matter when I do that?**

It did in Anthropic's August 24, 2026 test of a triage agent on Claude Sonnet 5 with the 5-minute prompt cache. Both changes break the cache, so cached tokens get written again instead of read. Sessions that switched to the default effort and added the tool mid-session, at requests 12 and 17, averaged $0.95 USD. Sessions that made both changes together on the first request after the first compaction (the step that summarizes a long context) averaged $0.75 USD. The $0.20 USD gap had a 95% confidence interval of $0.11 to $0.29 USD, with five sessions per arm, costed at list prices.